**Do S3 and Google Cloud Storage buckets age out EFS data the same way?**

*We're choosing a cloud for customer-owned storage and I'd like to compare how data leaves each kind of bucket.*

They use different mechanisms. With Enterprise Frontier Safeguards (EFS, in beta), a Google Cloud Storage bucket works by object age: its own lifecycle rules delete each object of Sealed Safety Data after that object is 28 days old. Don't change those rules.

An Amazon S3 bucket works by versions. Because the bucket keeps versions, a delete by Anthropic's maintenance role only adds a delete marker, and the old version stays behind. The bucket's lifecycle rules permanently delete each old version at least 3 days after that delete, and then they remove the marker.